Helena, a freelance translator on Claude's Pro plan, wants to review the add-ons she set up months ago. She remembers three separate tabs, yet she cannot find them where they used to be.

Those tabs have been replaced. One Plugins page now takes the place of the separate Skills, Connectors, and Plugins tabs, so Helena should open the Plugins page instead of hunting for a tab named Skills or Connectors. The change applies on four Claude plans: Free, Pro, Max, and Ultra. Her Pro plan is among them, which explains the different layout. When a fellow translator on the Free plan asks where the Connectors tab went, Helena can give the same answer, since the single Plugins page replaces all three tabs on that plan too.